**`usageLimitRequestUrl` in Claude Desktop**

`usageLimitRequestUrl` is a Claude Desktop setting, for version 20.24353.0 or later, that holds the address of an organization's own page for asking for more. When a user reaches a Claude apps gateway's spend limit or the token limit and can't ask for more in the app, Claude Desktop shows a **Request more** button that opens the page. Devices should be updated before the key is set, because an earlier version doesn't recognize it.